**Q: The Claude Code transcript files are just JSON lines, so I'm going to write a parser for a usage dashboard. That format's stable, right?**

It isn't. Every line holds one JSON object, which may be a message, a tool use or result, a record of a request Claude Code sent the model, or a metadata entry. The shape of those entries is internal to Claude Code and differs between versions, so any release could break your parser.

Use `/export` for a readable transcript. For scripts, use `claude -p --output-format json`, `claude -p --resume`, hooks, or the Agent SDK. This command asks an existing session a follow-up question and extracts the answer:

```bash
claude -p --resume <session-id> --output-format json "summarize what we changed" | jq -r '.result'
```